While porting a Claude Opus 4.6 service to `claude-opus-5-6`, list what your client attaches to each Messages API request and ask of each beta opt-in whether the new model needs it. Delete the ones it doesn't. Services on Claude Opus 4.1, Claude Opus 4.5 and Claude Opus 4.7 should go through the same pass. The Claude Opus 5.6 migration checklist names this task as removing beta headers that the model doesn't need.